Two of Tomasz's relatives had the same idea when he opened his bicycle repair shop, and each bought him time on Claude. His plan was to sit down one evening, enter both codes back to back, and end up with one long run of paid access.

Claude gift subscriptions don't work that way. It isn't possible to redeem multiple gifts at one time, and redemptions can't be stacked on top of each other. Tomasz has to pick one gift and redeem that one on the web, either through "Redeem your gift" in the email or by entering its code at claude.ai/gift/redeem. Each gift expires 365 days after its purchase date, so comparing the two purchase dates shows him which one runs out first and helps him choose.